Tickets keep opening at a semiconductor plant's service desk with the title "Claude configuration drift", yet technicians often find nothing different. The monitor files one whenever a Slack channel's last-changed time advances.

That time is `updated_at` on the channel object in the Claude Tag API, a beta for Claude Enterprise organizations only. It moves when a setting changes through the API, in claude.ai, or in Slack. It can also move for a change that no response shows, which explains the empty tickets.

The monitor should take a later value as a cue to call Get Slack Channel again, compare the returned settings with its saved copy, and file a ticket only on a difference. The timestamp has gaps in the other direction too. It might not move when a person changes the reply mode of a channel shared across workspaces of a Slack Enterprise Grid, and attaching or detaching a Bundle doesn't move it by itself.